# The Bundle Domain object returned by Claude Tag

When Create Bundle Domain, a beta Claude Tag endpoint of the Claude API, succeeds, it answers with HTTP 200 and an object describing a Bundle Domain, which is a network rule that allows or blocks requests in the sessions that can use a Bundle. The object has eight top-level fields: `id`, `action`, `bundle_id`, `created_at`, `match`, `read_only`, `type`, and `updated_at`. The value of `type` is `"bundle_domain"`.

Two of the fields are identifiers, and their prefixes tell them apart. The rule's own `id` begins with `apr_`, as in `apr_01SvpyRQK3nN6eH9uhRA7n1q`. The Bundle that holds the rule appears in `bundle_id`, which begins with `capp_`, as in `capp_011CZkZjLP1cWxj5EtMmdgbq`.

The `match` object describes the covered requests through five keys: `condition`, `hosts`, `methods`, `path_patterns`, and `ports`. In a sample response for an allow of `example.com`, `methods` is `["GET", "HEAD", "OPTIONS"]` and `ports` is `[443]`, which are the defaults for an allow. The `condition` key would hold a CEL expression that the requests also fit. It is null in the sample, and this API cannot set it. A null in `methods`, `path_patterns`, or `ports` means every method, every path, or every port.

The remaining fields describe the rule's state. `read_only` is true when this API cannot update or delete the Bundle Domain, and the sample shows `false`. `created_at` records the creation time and `updated_at` the time of the last change. Both are date-time strings, and in the sample both read `2026-12-01T17:00:00Z`.